**Q: Marketing wants a quick logo swap on our live Claude Linked billing app. That's purely cosmetic, so no side effects, right?**

It has a real one. On a live Linked billing app (Claude Platform OAuth, beta), changing the logo, name, homepage, or redirect URIs restricts new connections to the people on the app's **Test users** list until Anthropic approves the change. Should Anthropic reject it, the restriction remains. Time the swap for when you can accept a pause in new customer links.

Edits to the app's permissions or client authentication are different: they don't trigger a review. And if your organization has invoiced billing, no change to the live app triggers one.